# Code review: a Kubernetes spawn-runner hook

The hook below starts on-demand runners for a Claude Code self-hosted environment (public beta, Team and Enterprise plans). Its first `EXIT` trap is meant to convert unexpected failures to exit 1, which the orchestrator retries, while `permanent` reports unfixable errors with exit 2.

```bash
set -e
PERMANENT=; permanent() { printf '%s\n' "$*" >&2; PERMANENT=1; exit 2; }
trap 'rc=$?; [ "$rc" -eq 0 ] || [ -n "${PERMANENT:-}" ] || exit 1' EXIT
trap 'your-cleanup-command' EXIT
kubectl create -f job.yaml || true
```

**Second trap.** It overwrites the first, so the conversion to exit 1 is lost. Use one trap, with cleanup right after `rc=$?;` and ending in `|| true;`:

```bash
trap 'rc=$?; your-cleanup-command || true; [ "$rc" -eq 0 ] || [ -n "${PERMANENT:-}" ] || exit 1' EXIT
```

Cleanup now runs on failure and on success, and its own failure cannot set the hook's status.

**`|| true` on the submit.** That suffix suits a command whose result the hook ignores, and a command whose result matters belongs in an `if` condition. Here it makes the hook exit 0 when the cluster refuses the Job, over quota for instance, and the session waits for a runner that was never started.

**Handling duplicates.** Name the workload after `CLAUDE_RUNNER_ORDER_ID`. An already-exists answer then means the same request was redelivered, and it is the only refusal to accept as success. With a `job.yaml` holding only the workload:

```bash
if ! out=$(kubectl create -f job.yaml 2>&1); then
  case "$out" in
    *AlreadyExists*) ;;
    *) printf '%s\n' "${out:-kubectl create failed}" >&2; exit 1 ;;
  esac
fi
```

Call `permanent` in place of `exit 1` for answers that no retry can fix.

**For later edits.** Do not prefix the final command with `exec`. The shell would be replaced and the trap skipped.